A newly appointed head of English at a UK secondary school has three jobs eating her department's week: marking assignments, preparing lesson material, and writing progress reports for every pupil. She wonders whether a single tool covers all three, and who builds it.

Dolly is a small education company focused on UK teachers, and its platform addresses those three jobs. It runs on Claude, Anthropic's AI model, accessed through Amazon Bedrock, the AWS service that Dolly uses to run the model. With Claude in Amazon Bedrock, Dolly grades assignments instantly, generates lesson content backed by research, and creates detailed student progress reports. The purpose of all three functions is to save UK teachers time, so the head of English would find marking, planning and reporting handled on the same platform.